Five verdicts determine the next step for an outcome (a rubric-graded task) in Claude Managed Agents (beta): `satisfied`, `needs_revision`, `max_iterations_reached`, `failed` and `interrupted`. The verdict arrives in a `result` field, next to `explanation`, `usage`, `iteration`, `outcome_id` and `outcome_evaluation_start_id`. A client finds all of these on the event that reports the grader completing a single iteration, `span.outcome_evaluation_end`.